**Adding a competition math solver to Claude Code**

To get a competition math solver with adversarial verification in Claude Code, a user installs it from Anthropic's `claude-plugins-official` marketplace by entering this command:

```
/plugin install math-olympiad@claude-plugins-official
```

What it adds is the plugin named math-olympiad, kept in the folder `plugins/math-olympiad` of the GitHub repository anthropics/claude-plugins-official.